**Can Claude Code tell me which big project is most worth doing? I want something that ranks large jobs, ideally around one goal.**

Yes, that is what `/big-bets` does. It has Claude find and rank high-value jobs, meaning the large pieces of work that could make or save you the most money. Enter `/big-bets` at the Claude Code prompt or in a new cloud session. The command requires access to auto mode, and it is in public beta on some plans only. It's also unavailable in organizations with the HIPAA configuration.

To narrow the search to a goal or an idea, add a prompt after the command:

```text
/big-bets cut our cloud bill
```